`createFooter(date)` in the S&P Global tear-sheet skill returns a docx `Footer` containing two centered, italic lines at size 14 (7pt) in color 666666. The first line reads "Data: S&P Capital IQ via Kensho | Analysis: AI-generated | [date]", with the date string inserted at the end. The second reads "For informational purposes only. Not investment advice."

```javascript
new TextRun({
  text: `Data: S&P Capital IQ via Kensho | Analysis: AI-generated | ${date}`,
  italics: true,
  size: 14, // 7pt
  color: COLORS.FOOTER_TEXT,
  font: FONT,
})
```